`query()` in the TypeScript Agent SDK, when it sets neither `canUseTool` nor `permissionPromptToolName`, denies any tool call that would have prompted unless a `PermissionRequest` hook allows it. A bare `-p` run of Claude Code behaves the same way. `SDKPermissionDeniedMessage`, the `"permission_denied"` system event, reports those denials together with the ones Claude Code decides on its own, except denials on the `PreToolUse` hook path. Before v2.1.223, Claude Code didn't emit this event in runs without a callback.

```typescript
import { query } from "@anthropic-ai/claude-agent-sdk";

for await (const message of query({ prompt: "Hello" })) {
  if (message.type === "system" && message.subtype === "permission_denied") {
    console.log(message.tool_name);
  }
}
```